**My Java web handler calls `client.beta().agents().create` and then opens a session every time a user sends a request. A reviewer flagged it. What's wrong with that?**

Your reviewer caught a known Managed Agents pitfall: creating the agent in the request path. Agents in this beta feature are persistent objects meant to be created once and referenced by ID. In production, the create call belongs in setup. The handler should only call `client.beta().sessions().create` with the agent ID you stored earlier.

Creating agents through the Anthropic Java SDK still has a place, namely when you must provision them programmatically, though even then the call stays out of request handling. If you have no such need, the recommended route is to define the agent in a version-controlled file and sync it with the Anthropic CLI's `ant apply`.